A repository's own Claude Code settings files, `.claude/settings.json` and `.claude/settings.local.json`, can switch Remote Control auto-start off but have lost the ability to switch it on. Enabling it now goes through `/config` at user scope. This one-way rule for repo-local settings dates from Claude Code 2.1.222.